Marco manages a sales team and would like to know which rep put a product demo on screen during each customer call. His engineer wonders whether Zoom reports that moment at all. It does, through two webhook events, which are messages Zoom delivers to an app's endpoint when something happens in a meeting. The meeting event reference in the partner-built Zoom plugin for Claude states that `meeting.sharing_started` fires when a screen share begins, and its key payload fields are `participant` and `sharing_details`. The matching `meeting.sharing_ended` event fires when the screen share ends, and its key field is `participant`. The reference lists `sharing_details` only for the start event, so the engineer should save that field when `meeting.sharing_started` arrives. Both events include `participant`, which answers Marco's question about who was presenting.